**Q: The install finished without errors, but how can I tell whether scvi-tools is really working and whether it can see my graphics card?**

Run the verification script from the scvi-tools environment reference in Anthropic's Bio-Research plugin. It prints the `__version__` of scvi, scanpy and torch (PyTorch), then calls `torch.cuda.is_available()` to report whether a GPU is available. When one is, `torch.cuda.get_device_name(0)` gives its name and `torch.cuda.get_device_properties(0).total_memory` gives its memory, which the script divides by 1e9 to print in GB.

```python
import scvi
import torch
import scanpy as sc

print(f"scvi-tools version: {scvi.__version__}")
print(f"scanpy version: {sc.__version__}")
print(f"PyTorch version: {torch.__version__}")
print(f"GPU available: {torch.cuda.is_available()}")

if torch.cuda.is_available():
    print(f"GPU device: {torch.cuda.get_device_name(0)}")
    print(f"GPU memory: {torch.cuda.get_device_properties(0).total_memory / 1e9:.1f} GB")
```